**Q: After upgrading Claude Code, our OpenTelemetry dashboard lost its safety events, and some MCP servers that used to show as `custom` now have names. Did something change upstream?**

Both effects match changes in Claude Code 2.1.312. First, Claude Code stopped sending the `claude_code.safety_event` OpenTelemetry event. Second, `mcp_server.name` now reports the real server name instead of `custom` for one group of servers: fixed-URL remote MCP servers declared by plugins from the official Anthropic marketplace. The renaming is stated only for servers that meet all of those conditions, meaning they are remote, have a fixed URL, and are declared by a plugin from that marketplace.